**How to get started with Claude via AWS AI Factories**

Claude via AWS AI Factories puts Claude in a customer's own data center on infrastructure that AWS builds and operates. Anthropic presents it as a way around the specialized expertise, years of effort, and ongoing operational complexity that it says come with standing up AI infrastructure for the most capable models.

1. **Identify the workload.** Anthropic points customers to this product for workloads where regulatory, security, or data sovereignty rules require data to stay in their data center.
2. **Check the geography.** Availability is limited to approved geographies.
3. **Contact the Anthropic account team.** This is the starting point that Anthropic gives for using Claude via AWS AI Factories.
4. **Agree on operators with AWS.** Operator nationality and security clearance are settled jointly by the customer and AWS.
5. **Let AWS deploy and operate the infrastructure.** Both tasks fall to AWS.
6. **Use existing AWS resources.** After the AI Factory goes live, it connects to the AWS services, tools, and data pipelines the customer already uses.

Two commitments in Anthropic's announcement were stated in the future tense and matter for planning. New Claude models will reach a customer's AI Factory when they launch in AWS Regions, carrying the same Amazon Bedrock capabilities and APIs. Anthropic's Enterprise Frontier Safeguards, which was in public beta when the product was announced, will also be available.